Lars runs a Model Context Protocol (MCP) server locally over stdio (standard input and output) and passes it an API secret when it starts. He has two questions: how such secrets should be handled, and how certificates should work for a remote server he plans to build.

The two questions go to different groups. The MCP Security Interest Group covers transport-adjacent security, which means secrets handling, process isolation and unauthenticated surface area for stdio and other non-HTTP transports, where the MCP HTTP authorization specification does not apply. His secrets question belongs in the `#security-ig` channel on the MCP Contributors Discord. Transport wire security, namely TLS, mTLS and certificate handling, is out of scope for the Security Interest Group and belongs to the Transports WG (Working Group), so the certificate question goes there.